**Q: Anthropic signed off in writing on our own eligibility criteria for Enterprise Frontier Safeguards. Do I still start by looking each new customer up on Anthropic's eligibility list?**

Start with your criteria. A platform whose Enterprise Frontier Safeguards (EFS) eligibility criteria have Anthropic's written approval applies them to the customer before anything else. Keep a record of three things: which criteria you applied, the date, and the outcome.

What follows depends on the result. A customer who satisfies the criteria and also has a direct agreement with you can be marked as eligible for EFS with no list lookup. Both conditions are needed for that shortcut. When the customer falls short of the criteria, check Anthropic's eligibility list as well.